During a code review, Lena spots a subtraction she doesn't understand and asks why the cached Zoom token is kept for slightly less time than Zoom says it lasts. The line comes from the S2S (Server-to-Server) OAuth with Redis example in the partner-built Zoom plugin, in the anthropics/knowledge-work-plugins repository:

```javascript
const setToken = async (redis, { access_token, expires_in }) => {
  // Cache with TTL (10 second buffer before actual expiration)
  await redis.setex('access_token', expires_in - 10, access_token);
};
```

Zoom returns `expires_in` along with the access token. The example sets the Redis TTL, the time until Redis drops the key, to `expires_in - 10` seconds, so the cached copy disappears 10 seconds before the token actually expires. According to the example, this 10-second buffer prevents race conditions. Lena leaves the subtraction in place.